`sandbox.network` is the Claude Code setting that controls which hosts, ports and sockets sandboxed Bash commands reach. Two of its sub-keys deal with domains. `sandbox.network.allowedDomains` pre-allows domains so that sandboxed commands don't prompt for them. `sandbox.network.deniedDomains` blocks domains, and the block holds even when the domain falls inside an allowed wildcard. The parent key and both sub-keys can go in any settings file: user, project, local or managed.